Looking back over earlier discussions and getting ready for meetings, all while staying inside Claude, is the benefit for teams claimed by the Otter.ai entry in the Claude marketplace. The entry attributes this to Otter's MCP Server, whose tools find meetings by date, participants or topics and give access to full transcripts, summaries and action items.